**The /skills command after installing scvi-tools**

`/skills` is the command that a Claude Code user runs to check that the `scvi-tools` skill, the scVI-Tools skill bundle for single-cell analysis, is listed. It is the last installation step. Once the skill's ZIP file has been unzipped into a `scvi-tools` folder inside `~/.claude/skills/`, the user starts Claude Code and enters:

```
/skills
```

The name to look for is `scvi-tools`.